`disable_telemetry` and `data_dir` had to be placed at the top of config.toml in the Claude Science desktop app, which has since closed. They belonged above the first line in square brackets, such as `[update]`:

```toml
disable_telemetry = true
data_dir = "<path>"

[update]
auto_update = false
```

Below such a line, Claude Science ignored both keys and showed no message. Moving a `data_dir` line up from below a bracketed line didn't move work already on the computer, so members could stop seeing that work in Claude Science.